# Teleport: continuing a Claude Code cloud session in the terminal

Claude Code sessions that run on cloud infrastructure are called cloud sessions. Teleporting pulls such a session into a local terminal so that the work can continue there. It requires claude.ai subscription authentication.

On the command line, the flag has two forms:

```bash
claude --teleport                # interactive session picker
claude --teleport <session-id>   # resume one specific session
```

The `--resume` flag does a different job. It reopens conversations stored in the current machine's local history, and cloud sessions do not appear in its list.

During a teleport, Claude first checks that the terminal is in the correct repository and then loads the conversation. Getting the session's branch as well depends on running `claude --teleport` with the teleport requirements met: a clean git state, a checkout of the same repository rather than a fork, a branch that was pushed to the remote, and the same claude.ai account that the cloud session used.

The conversation that arrives may be shorter than the one in the cloud. Claude Code compacts long sessions automatically, which means it replaces earlier messages with a summary. After compaction, the summarized messages are not copied to the terminal, and Claude carries on from the summary. The originals can still be read by scrolling up in the cloud session on claude.ai or in the Claude mobile app.

What the terminal receives is a separate copy. Work done there remains local and never shows up in the cloud session on claude.ai or in the mobile app. Someone who wants to keep directing the work from a phone after teleporting should start `/remote-control` in the local session.